A factory's maintenance assistant runs Claude on Microsoft Foundry and answers technicians' questions from thick equipment manuals in PDF form. To keep requests small, the developer wants to upload each manual once and point to it afterwards.

On Microsoft Foundry, PDF support is available for all models through the Messages API. Pointing to a stored file means using a `file_id` source, which references a PDF uploaded with the Files API. That source type carries a condition on Foundry: it needs a Hosted on Anthropic deployment. In Python, with `file_upload` as the result of the upload, the block is:

```python
{
    "type": "document",
    "source": {"type": "file", "file_id": file_upload.id},
}
```

She should confirm her deployment type before building on this design. The condition concerns `file_id` sources, so sending a manual as base64 data in the request is the alternative.